List Connector Request Blocks is an endpoint in Anthropic's beta organization API. A Connector Request Block blocks one directory connector for an organization, and this endpoint lists the organization's blocks. The results are ordered so that the most recently set block comes first. The call uses the GET method on the base path, with no connector ID in it:

```
GET /v1/organizations/connector_request_blocks
```